**Invalid names in the Claude Agent SDK `skills` list**

The `skills` list in the Claude Agent SDK names the Agent Skills that Claude can invoke, and each entry has to work as an exact skill name. In TypeScript Agent SDK 0.3.221 and later and Python Agent SDK 0.2.129 and later, `query()` rejects the list for names that include:

* An empty name
* A name containing parentheses, commas, or control characters
* A name padded with whitespace
* A wildcard form such as a bare `*` or a `:*` suffix

```python
from claude_agent_sdk import ClaudeAgentOptions

# Python: rejected by query(), because the name is padded with whitespace
options = ClaudeAgentOptions(skills=[" pdf "])
```